**The payroll journal entry in the payroll-prep skill**

Anthropic's small-business plugin, kept in the GitHub repository anthropics/knowledge-work-plugins, includes a payroll-prep skill. Its Books Sync reference sets out the journal entry that records a payroll run in the ledger. A standard entry has five components.

| Account | Side | Where the figure comes from |
|---|---|---|
| Wages expense (or job cost) | Debit | Gross wages by person, allocated |
| Employer payroll tax expense | Debit | Employer share only |
| Payroll liabilities — taxes withheld | Credit | Employee withholding |
| Payroll liabilities — employer taxes | Credit | Employer share |
| Cash | Credit | Net pay actually disbursed |

Two lines are debits and three are credits. The employer share of payroll tax appears on both sides, once as an expense and once as a liability. Employee withholding has its own liability line and is not part of the employer tax expense.

The wages debit can be split across jobs. When a business tracks labor to jobs, the skill has Claude allocate wages expense by the job hours already captured on the timesheets. The allocation is at fully burdened cost if the owner has supplied a burden rate, meaning a loading applied on top of wages. Without one, Claude allocates raw wages and labels them as raw wages.

Debits and credits must be equal. The skill reads an entry that does not balance as a sign that something in the underlying payroll figures is wrong, and it directs Claude to say so and stop. Plugging the difference to a suspense account, a holding account for unexplained amounts, is ruled out because "a forced balance hides the error permanently."